`size_bytes`, `md5`, `mime_type`, `filename` and `id` describe each file in the documented Get chat messages example of the Claude Compliance API (Claude Enterprise only). This entry is from `generated_files`:

```json
{
  "id": "claude_gen_file_01TbR8wAcCeFhJkLnPqStUvX",
  "filename": "requirements_summary.csv",
  "mime_type": "text/csv",
  "size_bytes": 2048,
  "md5": "89968669461d95416549937168269d6b"
}
```

The example's `files` entry has the same five fields plus `created_at`. Neither kind of entry holds the file's content, which is downloaded separately by passing the `id` to the content endpoint for that array.